A solar installer's app pays out a referral credit once an agent has checked 250 site surveys. The first version paid at the first quiet moment in the session, while surveys were still unchecked.

The agent runs on Claude Managed Agents (beta, header `managed-agents-2026-04-01`) and starts workflow runs. A workflow is a program that the agent writes to run many agents, and a run is one execution of it. An idle session is not proof that this work is finished. Two conditions must hold, in order:

1. Each run whose `workflow_run.created` event the app saw has also sent `workflow_run.status_ended`.
2. Afterward, `session.status_idle` arrives with `stop_reason` `end_turn`, and the app's own request, such as an interrupt, was not the cause.

The app can keep a set of open run IDs and release the credit only when a qualifying idle follows an empty set.